**When a Claude Code purge retry needs an explicit path**

Suppose you chose a project from an interactive list to clear its local Claude Code data, and the run reported `Couldn't delete`. Once the listed problems are handled, the retry should name the project by its path on the command line. That list appears when `claude purge` is run with no path, so the second attempt adds one, with `~/work/my-repo` replaced by the real location:

```bash
# first attempt: project picked from the list
claude purge

# retry: project path added
claude purge ~/work/my-repo
```